A contractor, Lena, copies an agent definition into a client's workspace and gets an HTTP 400 as soon as she saves it. The only unusual part is the line asking for global model processing.

In Claude Managed Agents (beta header `managed-agents-2026-04-01`), that line is the `inference_geo` pin inside the agent's `model` config:

```python
model={"id": "claude-sonnet-5-5", "inference_geo": "global"}
```

The workspace decides what the pin can point at. An agent's `inference_geo` must be a member of the workspace's `allowed_inference_geos`, unless that field is the literal `"unrestricted"`. Any other value is a 400 at save. If the client's list holds only `"us"`, Lena's `"global"` pin is refused. The list lives in the workspace's `data_residency` block on the Admin API, so she can check it there and pick a value the workspace allows.